Claude Platform on AWS lists an identical set of fourteen models for data residency in the Messages API and in Managed Agents, drawn from the Fable, Opus, Sonnet and Haiku families. Data residency covers where inference runs (`inference_geo`) and where data is stored at rest (workspace geo). On this platform the workspace geo is not configurable, and Claude Managed Agents sessions run with workspace geo `"us"`, currently the only available workspace geo.